**Design note: overlap between old and new material on the Agent Proxy**

Planned changes to Claude Code's self-hosted Agent Proxy keep the old key or certificate authority (CA) around until the new one has been shown to work. The proof differs by what is being replaced.

For the Agent Proxy key, the proof is the `doctor` health check. The old key is revoked only when the new key is in place and the `API:` line of `claude self-hosted-agent-proxy doctor` passes. The exception is a suspected leak, where the key is revoked at the start.

For a CA, whether the serving CA or the interception CA, the overlap happens in two places. On the runners, the new CA is installed alongside the old one and its fingerprint is checked. Running runners are replaced, at the cost of interrupting their sessions, so that all of them start with both CAs before the proxy restarts on the new files. On the proxy side, the old files are retained as a way back. The proof here is a session that works through the proxy, after which the old files are deleted and the old CA comes off the runners.

The proxy's address is tied to its certificate. On a VM, the CA script's `PROXY_SAN` value is the address that runners connect to. After an address change, the setup that points runners at the proxy is repeated, this time with a certificate naming the new address.